# Architecture review minutes: proposals for Inference hooks

**Background.** Inference hooks pass governed prompts to an AI security server, an HTTPS service that the organization or its security vendor operates, which answers allow or deny before inference. Their use cases include data loss prevention (DLP), sensitivity label checks on uploaded files, real-time transcript archival, prompt telemetry, and policy engines that apply an organization's own rules. DLP is the most common deployment.

**Item 1: connect the existing DLP scanner. Approved.** The server will forward each transcript to the scanner and deny prompts that carry regulated or classified material. The group noted that prompt checks don't inspect image-only content, so a screenshot of a document goes unexamined.

**Item 2: mask matched strings and let the prompt continue. Rejected.** A verdict is allow or deny. Redacting or rewriting a prompt is not supported.

**Item 3: limit which models staff can use. Approved for design.** A model allowlist is a policy-engine rule, enforced before inference. Project-scoped restrictions and working-hours controls belong to the same family and can be taken up later.

**Item 4: extend the hook to the team's API application. Rejected.** Inference hooks are available to Claude Enterprise organizations. Claude Platform organizations, meaning API access through the Platform, are out of scope.

**Item 5: cover the Amazon Bedrock workload. Rejected.** The feature is not available on Amazon Bedrock or on Google Cloud.

**Action.** Configuration requires the `organization:manage` permission. Only the Owner and Primary owner roles hold it, so the setup task goes to a person in one of those roles.